**Q: Before shipping a release I want a sanity check. I assume the pre-deploy command in Anthropic's knowledge-work engineering plugin prints the same generic list every time?**

It doesn't. The `/deploy-checklist` command of the engineering plugin in anthropics/knowledge-work-plugins builds a pre-deployment checklist that is customized to the service and to what is changing. A service name and version can follow the command:

```
/deploy-checklist auth-service v2.3.0
```

The checklist addresses four concerns: verifying tests, reviewing changes, checking dependencies and confirming the rollback plan. Those concerns define the command, while the resulting list is based on the particular service and deploy.